Junk transactions clutter the ledger of a small NFT studio, and its operations manager also suspects some tokens have nowhere to be booked. She doesn't want a draft mapping full of blanks.

The `tres-erp-rule-suggestions` skill, part of the TRES Finance plugin for Claude Code, deals with both issues in Step 4, before any ERP rule is proposed. For ignore rules, Claude presents noise candidates such as SPAM and IGNORED along with their transaction counts and asks which to ignore. For missing coverage, Claude flags gaps: assets without inventory accounts, and tags without matching accounts in the chart of accounts.

The skill states its principle directly: "Align on each layer before proposing rules. Don't present rules with `?` placeholders — resolve unknowns first." The manager therefore settles the junk and the gaps before she reviews a rule table.